**My teammate says what claude.ai tells Claude Opus 5 behind the scenes is a trade secret. True?**

*We were comparing notes on the chat app, and he insisted nobody outside Anthropic can read the instructions that Claude Opus 5 starts with there.*

He's mistaken. Anthropic makes that text available. The system prompt Claude Opus 5 runs with on claude.ai and in the Claude apps appears in the Claude Platform release notes, under system prompts. This link jumps to the model's own entry:

https://platform.claude.com/docs/en/release-notes/system-prompts/overview#claude-opus-5

Keep the scope in mind when you show it to him: the published prompt is the one used on claude.ai and the Claude apps. Claude Opus 5, released July 24, 2026, is now a legacy model, and Claude Opus 5.6 is the current Opus model.